**I've run a fair number of self-hosted products, and I assume the self-hosted Claude Managed Agents server ships traces and metrics somewhere out of the box. How do I switch that off?**

Nothing needs switching off, because both start disabled. The self-hosted Claude Managed Agents server records no traces and no metrics until you enable them yourself with the standard OpenTelemetry environment variables. Once enabled, the data goes only to the destinations that those variables name.

Metrics have a second route: the server can expose them on a Prometheus endpoint. That listener is also off by default and opens only if you turn it on.